Jonas looks at the process list on a build VM and asks three questions about Claude's work there: which account it runs under, how it signs in to the team's issue tracker, and where its history lives.

In a self-hosted Agent Proxy setup, the thing he is looking at is a session, the Claude Code process that does the work. The VM is its runner, the pod, VM, or container that registers with Anthropic and takes the session.

- **Account**: the session runs as the runner's user.
- **Service sign-in**: the proxy adds the credentials for the team's services, such as the issue tracker, to the session's requests.
- **Queue and history**: Anthropic has the session's queue and its transcript, the record of what Claude reads and writes.

Jonas now knows that the runner's user is the account to look for in the process list.